`message.content` holds the blocks of a Claude API response in the Rust SDK (the beta `anthropic` crate), and each block is a `ContentBlock`. Looping over `&message.content` and matching separates them: `ContentBlock::Thinking(block)` exposes the thinking as `block.thinking`, and `ContentBlock::Text(block)` exposes the reply as `block.text`. The match must always end with `_ => {}`, since the API can add variants.

```rust
use anthropic::types::messages::ContentBlock;

for block in &message.content {
    match block {
        ContentBlock::Thinking(block) => println!("Thinking: {}", block.thinking),
        ContentBlock::Text(block) => println!("Response: {}", block.text),
        _ => {} // always required: the API can add variants
    }
}
```